The wrapper that a dental software vendor wrote around Claude Platform's Compliance API returns only the status code and the parsed body, throwing the response headers away. Its author then guesses how long to pause, and sleeps thirty seconds after any failure. Two of the discarded headers hold the answers.

`retry-after` arrives with a 429 Too Many Requests and states how many seconds to wait before sending the request again, so the fixed sleep can be replaced by that value.

`x-should-retry` matters for server-side failures. On a 500 Internal Server Error, check it before any retry. On a 502, 503, 504 or 529, which are otherwise retried with exponential backoff, a value of `false` means no retry.

The fix is to pass both headers up to the retry logic along with the status.